A high-impact security response should wait for a person's approval, and a recommendation from an automated system does not remove that requirement. Responses that do run automatically should raise alerts so that a human can review them. Both rules exist to keep people informed about defensive agents and in control of them. Anthropic's Zero Trust for AI agents guide groups the two under the principle of clear escalation paths.